**Supplying a large subagent system prompt to Claude Code**

Some subagent system prompts are too big to hand over as a command-line argument. Since September 4, 2026, Claude Code has offered a way around that: store the text in a file and have Claude Code read it from there. The flag, introduced in version 2.1.261, is `--append-subagent-system-prompt-file`, shown below with an example file name.

```bash
claude --append-subagent-system-prompt-file ./long-prompt.txt
```